**Adding an environment and a skill next to my agent file**

*The agent part of `ant apply` makes sense now. I also need a cloud environment and a PR-summary skill. How is each one written?*

They take different shapes. For the Managed Agents environment, `environments/cloud.yaml` holds the environment create body:

```yaml
name: summarizer-env
config: {type: cloud, networking: {type: limited, allow_package_managers: true}}
```

That example defines a cloud environment with limited networking and package managers allowed. The skill is a directory rather than a config file: `skills/pr-summary/` counts as a skill because `SKILL.md` sits at its root. An agent can then point to it by relative path with `skills: [../skills/pr-summary]`. Both are synced by `ant apply` in Anthropic's `ant` CLI, version 2.18.0 or later.